**Q: What rules apply to software used in regulated life sciences development and manufacturing?**

According to Anthropic's Enterprise AI Transformation Guide for Life Sciences, software that supports regulated development and manufacturing must meet Good Practice expectations, abbreviated GxP. For electronic records and signatures, it must also meet 21 CFR Part 11. The guide translates these requirements into three practical features: validated systems, controlled changes and complete audit trails. It advises organizations adopting AI to build for these requirements from the start, in line with its broader warning that retrofitting compliance after deployment is costly and sometimes impossible without rebuilding.